A developer is writing an asset-tracking tool that Claude Enterprise customers connect by pasting in a Compliance Access Key, the key type used for the Compliance API. The tool lists each customer's plugins through the Admin API's Plugins API, which accepts such a key for reads when it has `read:compliance_org_data` and the Compliance API is on. The developer wonders whether the setup form needs a field for choosing an organization.

The answer depends on the key. A key restricted to one organization reads that organization and no other, so a picker has nothing further to offer it. A key that has no organization of its own must send the `organization_id` query parameter on every Plugins API read. Its value is a linked organization's UUID or its `org_`-prefixed ID. The form therefore needs to collect that value for keys of the second kind, and the tool must attach it to each call.